**Keeping datasets on your own infrastructure with Claude Science**

A research group that wants its datasets to remain on machines it controls can put Claude Science where the data already sits, on its own Linux server or virtual machine. Two limits remain. Anything Claude reads into the conversation still leaves that infrastructure, and the model's inference still happens on Anthropic's service. This setup is known as running Claude Science next to your data. Standalone desktop app access ended December 16, 2026, or January 8, 2027 for Enterprise.